**Autocomplete-style search needs to be fast and cheap, but our research tool needs the best matches possible. One Voyage AI model for both?**

The two goals point to different models. Anthropic doesn't offer its own embedding model, and Voyage AI by MongoDB is one provider you can use alongside Claude. Its recommended general-purpose models trade quality against efficiency:

- `voyage-4-lite` has the lowest latency and cost, which suits the as-you-type search.
- `voyage-4-large` has the best quality, which suits the research tool.
- `voyage-4` balances the two, so consider it if you want a single model.

All three have a 32,000 context length and default to 1024 dimensions. Whichever you pick, set `input_type` to `"query"` or `"document"` when embedding text for retrieval.